Today's lumber prices are what a home-renovation estimator has to quote, but its agent was copied from a coding example with browsing turned off, and it brings back nothing current.

A Claude Managed Agents job that reads live web data needs two things. First, `web_search` and `web_fetch` must be enabled in the agent's built-in toolset, shown here in Python:

```python
agent = client.beta.agents.create(
    name="Price Reader",
    model="claude-opus-5-6",
    tools=[
        {
            "type": "agent_toolset_20260401",
            "default_config": {"permission_policy": {"type": "auto"}},
            "configs": [
                {"name": "web_fetch", "enabled": True},
                {"name": "web_search", "enabled": True},
            ],
        },
    ],
)
```

Second, the environment's networking has to permit the sites. In `limited` mode these tools reach only the hosts in `allowed_hosts`, and when none are listed they return no page or search result. The developer lists the supplier sites there, knowing that a listed host is also open to the sandbox.